**I tried logging in to our self-hosted Claude Managed Agents server using `http://cma.example.com`, since it's an internal host. Is that allowed, and am I even running it from the right folder?**

That URL doesn't qualify. The login command needs an `https://` server URL, and it accepts `http://` for only three hosts: `localhost`, `127.0.0.1`, and `::1`. An internal hostname isn't on that list, so it needs `https://`.

As for the folder, run the command from the top of the extracted archive:

```bash
./cma-server-admin login https://cma.example.com
```

Replace the example URL with your server's address. Each developer runs this command personally to sign in from a terminal through your identity provider. If your administrator registered a redirect URI other than `http://127.0.0.1/callback`, append the matching `-listen` flag.